Redlining is one of the document tasks that Claude's file creation feature supports in the Claude app. Claude edits a document by leaving suggestions and comments on it, the way a real coworker would. The user then reviews that markup and takes the feedback where they want it, leaving the rest aside. File creation is the broader ability that lets Claude create and work directly on files and return them for further edits.